**I've written a Claude Code mod in a folder called `hello-tabs`. How do I run it to see if it works?**

Start Claude Code from your shell with the `--plugin-dir` flag pointing at the mod's directory:

```bash
claude --plugin-dir ./hello-tabs
```

Once the session is up, type the mod's command at the Claude Code prompt rather than in the shell. If the mod registers a command named `hello-tabs`, you run `/hello-tabs`, and a mod that opens a pane from that command shows it.

To test values the mod saves between sessions, exit, start Claude Code again with the same `claude --plugin-dir ./hello-tabs` command, and run `/hello-tabs` a second time.